Elena, a data engineer at a media company, reaches Claude through Google Cloud in the Anthropic managed setup. Her team switched tracing vendors, and she needs to cut off the old one. She authenticates with gcloud day to day and wants to know which URL and credential the removal request uses.

For Google Cloud (Anthropic managed), the beta Delete a Telemetry Destination request goes through `claude.googleapis.com` under her project, with a gcloud access token as the bearer token:

```bash
curl https://claude.googleapis.com/v1/projects/$ANTHROPIC_GOOGLE_CLOUD_PROJECT/locations/global/claudeOrganization/invoke/v1/organizations/telemetry_destinations/$DESTINATION_ID \
    -X DELETE \
    -H 'anthropic-version: 2026-10-21' \
    -H "Authorization: Bearer $(gcloud auth application-default print-access-token)"
```

She sets `ANTHROPIC_GOOGLE_CLOUD_PROJECT` to her project and `DESTINATION_ID` to the old vendor's `tdst_...` ID. The inline gcloud command supplies the token. The destination and its workspace list are then removed permanently, and spans stop going to it.